A support engineer returns from two weeks of leave and needs to catch up on a bug that customers keep mentioning. She doesn't remember the ticket number, and the discussion under it has probably grown long. Her company keeps its tickets in YouTrack.

With the YouTrack plugin for Claude, she can ask Claude to find and summarize the issue. The plugin offers five tools for finding and reading issues:

- `search_issues` searches for issues.
- `get_issue` retrieves one issue.
- `get_issue_comments` retrieves the comments on an issue.
- `get_issue_fields_schema` retrieves the schema of issue fields.
- `get_saved_issue_searches` retrieves saved issue searches.

For her case, `search_issues` locates the bug, while `get_issue` and `get_issue_comments` supply the material for a summary. The plugin requires automatic OAuth client registration in YouTrack.